Usage credits are the funds held in a Claude Console organization's balance, and they are what make the Claude API and Workbench available to that organization. After you create the organization, you have to add usage credits to its balance before either tool can be used. Adding them involves supplying some information about the organization and its use case, then entering payment details and funding the account.